**`find` commands for links behind skipped `/rewind` files**

Two `find` commands check for links on macOS or Linux after a Claude Code `/rewind` code restore warns `Restored the code, but skipped N files`:

```bash
find . -type l
find . -type f -links +1
```

The first lists symlinks, and the second lists hard-linked files. A tracked path that is or became a link is one of the reasons the restore skips it.